Running several services at once with a small team was a development structure that had been out of reach at its team size, until engineers began working with Claude Code. That account comes from Anthropic's customer story on Classmethod, a cloud integrator in Japan. The company's own phrase for the change was that "parallelization of thinking enables simultaneous progress on multiple projects."